# Design note: three ways access ends in the Microsoft 365 connector

The Microsoft 365 connector for Claude Desktop in Claude for Government keeps each member's sign-in tokens on that member's device, encrypted, and they persist when the app restarts. Disconnecting, ending a sign-in and revoking a permission are separate actions with different reach and timing.

**Disconnect is local.** A member who selects **Disconnect** deletes the connector's stored tokens from the device. With brokered sign-in, where the operating system handles the account, the work or school account remains afterward and **Connect** brings up the account picker again.

**Ending a sign-in removes one member's session.** An administrator revokes the member's sessions in the Entra admin center. On the brokered path, the alternative is removing the account from the device, through Windows Settings (**Accounts > Access work or school**) or macOS Company Portal. Session revocation works within minutes on Claude Desktop 1.49585.0 or later where Microsoft's Continuous Access Evaluation applies. In other cases, including earlier versions, it waits for the current access token to expire.

**Revoking a permission removes a capability.** The Microsoft Graph permission is cleared under **Access** on every **Microsoft 365** card that uses the application. It is then removed from the app registration's **API permissions** and revoked under **Enterprise applications** > the application > **Permissions**, both in the Entra admin center. Member-approved permissions, listed on the **User consent** tab, follow Microsoft's own steps. An access token already issued lets Claude use the revoked permission until that token expires, up to about 28 hours later, and session revocation can shorten the wait.